A presentation checker that flags overlapping text boxes marks each exported slide with `"transformations": {"oversized_image": "error"}`, which tells the Claude API to refuse an image instead of resizing it. A 1920×1080 slide sent to a standard-tier model comes back as a 400 `invalid_request_error`:

```text
messages.0.content.0: image dimensions 1920x1080 exceed the maximum image size of a model named on this request and would be downsized to 1456x819; scale the image to at most 1456x819 or set the image's oversized_image setting to "downsize"
```

The developer was about to shrink the slide in ten-percent steps until it passed, but the message already holds the answer. It names the slide's dimensions and the largest dimensions that fit. That target is the biggest size, at the slide's aspect ratio, that every model named on the Messages request accepts. Rescale to 1456×819 and resend.